A wedding florist is willing to let an assistant review her everyday checking account and one card, but she has a savings account she would rather leave out. She wants to know exactly what becomes visible.

Personal Finance in Claude, announced by Anthropic on November 5, 2026, sees data for the accounts a user chooses to connect, and only those. For each of them, Claude sees:

- the bank's name
- the account's name, type, and last four digits
- balances and credit limits
- up to two years of transactions

If she connects just the checking account and the card, the savings account stays outside Claude's view, and Claude's answers about her money come from the two accounts she linked.